Binti is a small technology company based in North America that works in child welfare. It helps child welfare agencies modernize the way they support children and families, with the stated aim that every child can have a family. According to Anthropic's customer case study on Binti, the company partners with three kinds of agencies (state, county and private) to streamline the complex processes involved in child welfare work.